**Reacting to alerts and to displayed text**

To get a desktop alert when Claude is waiting for your input, without watching the terminal, run a hook each time Claude Code sends a notification. The event for that is `Notification`. A different need is to run a hook during the display of the assistant's message text, and Claude Code exposes that moment as `MessageDisplay`. Both are hook events, the lifecycle points at which Claude Code runs user-defined handlers.